**Worked example: testing an MCP tunnel with a hello server**

A developer has access to MCP tunnels on Claude Platform, a research preview that requires an access request, but has no MCP server to expose yet. A minimal Python server is enough for a first test of the Anthropic Helm chart:

```python
from mcp.server import MCPServer

mcp = MCPServer("hello-server")


@mcp.tool()
def hello(name: str = "world") -> str:
    """Say hello to someone."""
    return f"Hello, {name}!"


if __name__ == "__main__":
    mcp.run(transport="streamable-http", host="0.0.0.0", port=9000, stateless_http=True)
```

The `@mcp.tool()` decorator exposes one tool, and `mcp.run` serves it with the `streamable-http` transport on port 9000. The developer deploys it in the `mcp-tunnel` namespace and puts a Kubernetes Service named `hello-mcp` in front, also on port 9000.

Next, the developer pulls the chart's defaults into a file for editing:

```bash
helm show values \
  oci://us-docker.pkg.dev/anthropic-public-registry/charts/mcp-tunnel \
  --version 2.1.0 > values.yaml
```

Routes go under `gateway.config.routes`, where each upstream MCP server gets an entry pairing a name with an address that the cluster can reach. The test has one:

```yaml
gateway:
  config:
    routes:
      echo: http://hello-mcp:9000
```

A route's name becomes the prefix of the hostname that Claude uses, so this server is reached at `echo.<your-tunnel-domain>`.

One cluster property remains to be checked, because `hello-mcp` is an in-cluster Service. Certain managed Kubernetes distributions assign the Service CIDR from outside the standard private ranges. On such a cluster, the developer adds `gateway.config.upstream.allowed_ips` to `values.yaml` for the tunnel's upstream IP validation.